**Q: I thought any reply that agent view couldn't deliver was held until the session restarted. Is that true for everything I send from a peek?**

Not since Claude Code v2.1.290. A peek reply is the answer or message that you send while peeking at a background session in agent view, the research-preview screen opened with `claude agents`. Version 2.1.290 stopped saving an undeliverable peek reply for the next restart in two cases:

- The reply starts with `/`.
- The reply answers a question with predefined choices while the session's process is running.

If a slash command or a choice-style answer of that kind fails to deliver, don't wait for a restart to apply it, because Claude Code didn't keep it. Send it again if you still want it to reach the session.